**How should I read "TLS failure", "Timeout" and "Connection failure" when the Claude API can't deliver OpenTelemetry spans to my endpoint?**

Each appears when you hover over **Failing** in the Claude Console's **Delivery** column for a destination, the OTLP endpoint that receives your spans.

- **TLS failure:** there's a TLS problem, such as one with the endpoint's certificate.
- **Timeout:** the endpoint was too slow to respond. It must finish the TLS handshake within 5 seconds and send response headers within 5 seconds, and a delivery times out after 10 seconds in total.
- **Connection failure:** the API couldn't connect to the endpoint. The endpoint has to accept HTTPS on port 443.

All three failures are retried later, a limited number of times.